The line under each heading in an S&P Global plugin tear sheet is not a separate element. It is a single, size-1 bottom border in CCCCCC (`COLORS.TABLE_BORDER`) attached to the heading paragraph, which has 12pt of space before it (240) and none after. The heading text itself is bold 11pt, docx size 22, in the PRIMARY color. One call produces all of this as one paragraph: the tear-sheet skill's `createSectionHeader(text)`.

```javascript
new TextRun({
  text: text,
  bold: true,
  size: 22, // 11pt
  color: COLORS.PRIMARY,
  font: FONT,
})
```